Keeping what Claude remembers in one project fully apart from everything else takes a single change on that project's page. Without it, Claude combines the project's own memory with memory from chats outside of projects, and what gets saved to the project can come up in those outside chats when memory is on. Memory from other projects isn't used either way. The setting to switch off is found under Memory on the project's page and is named "Use account memory."